An events company creates a Claude project for each conference it organizes. After a season, dozens of finished projects clutter the workspace, and a developer wants a nightly job to clear them out along with their uploaded files.

Since December 11, 2026, the Claude Compliance API can delete projects in the new projects experience, as well as their files. That makes the cleanup job possible for projects of that kind.

The deletion reaches further than the project. Deleting such a project also deletes its remote sessions, and this can affect chats that continue in those sessions. A planner still chatting about next year's venue in one of them could be disrupted.

The job should therefore run in a fixed order: export whatever must be kept, such as speaker notes, and only then delete the project. Checking with the project's users about ongoing chats belongs before the delete as well.